Proving to `auth.claude.com` that a pushed authorization request comes from your back end takes a short-lived JWT from your identity provider, whose `aud` claim is the **Expected audience** on your app's **Client authentication** tab. Public clients skip this because they have no such token. Apps that do authenticate this way in the Sign in with Claude beta place the JWT, called the client assertion, in the JSON body sent to `/v1/oauth/par`, using two fields: `client_assertion_type` and `client_assertion`.